**My build tooling needs to create a directory named `refs`. Can I stop Claude Code from renaming or removing it when Bash sandboxing is on?**

Yes, by meeting two conditions. Start your Claude Code sessions with no `HEAD` file or symlink sitting beside the folder, and leave something inside the folder so that it isn't empty. The same advice applies to a new `objects` folder. As background, Bash sandboxing runs Claude's shell commands in a sandbox, and when a sandboxed command ends, Claude Code can rename or delete a new `HEAD`, `objects`, or `refs` entry, even one you made. An empty folder can be deleted, while a folder with contents can be renamed to `<name>.claude-sandbox-quarantine-<hex>`.